**Worked example: projecting end spend with x-ads-budget-pacing**

The x-ads-budget-pacing skill belongs to X Ads - Automations.app, a Claude marketplace plugin of 12 read-only skills for X Ads (Twitter Ads). Its inputs are actual spend and elapsed eligible days, and its base-case projection follows this formula:

end spend = average daily spend × remaining eligible days + to-date spend

All figures below are hypothetical. Suppose a campaign has a $6,000 budget over 30 eligible days, and it has spent $1,800 after 12 of them.

1. Average daily spend is $1,800 ÷ 12 = $150.
2. Remaining eligible days are 30 − 12 = 18.
3. Base-case end spend is $150 × 18 + $1,800 = $4,500.

At this pace the campaign would finish $1,500 short of its budget.

The skill also compares required daily spend with recent delivery. In this example $4,200 is left, so using the whole budget would take about $233 a day for 18 days. If the campaign has recently delivered $170 a day, it is running roughly $63 a day below that level.

Spend figures do not show what the money achieved. A sibling skill, x-ads-campaign-plan, ties the business outcome to a measurable result. If the example campaign aims at traffic, that skill uses link clicks and downstream sessions. If it aims at awareness, the skill uses CPM (cost per thousand impressions), with reach and frequency where available.